Sam starts a slow test suite through Claude Code, goes to walk the dog, and keeps unlocking his phone to see whether it has finished or stalled on a question.

When Claude Code Remote Control is active, Claude can send push notifications to his phone. A push can arrive when a long-running task finishes or when Claude needs a decision from him. He can also ask for one directly in his prompt:

```
notify me when the tests finish
```

Pushes need setup first: feature-flag fetching left on, the Claude app for iOS or Android signed in with the same account and organization as the terminal, notification permission granted, and the push options enabled in `/config`. Claude Code skips mobile pushes while Sam is typing in the connected terminal.